Customer-managed encryption keys (CMEK), OpenTelemetry audit export, and the Compliance API are among the controls on Claude's Enterprise plans. According to Anthropic, controls such as these also extend, on Enterprise plans, to Claude's work inside Google Docs, Sheets, and Slides through the Claude for Google Workspace add-on, which was in public beta as of October 6, 2026.